A designer sells prints under a brand registered in the United States. She finds a shop in another country using both her brand name and her artwork, and asks her lawyer whether her American rights and damages reach that far.

The cease-desist skill in the ip-legal plugin of Anthropic's anthropics/claude-for-legal repository separates the two kinds of right. According to the skill, trademark rights are territorial: "a US registration does not travel." Copyright differs in being multilateral under Berne, yet its enforcement is jurisdiction-specific. Statutory remedies, including US §504 statutory damages, turn on local law.

When her lawyer uses the skill to draft a cease-and-desist letter, it tells Claude to flag conduct, a counterparty or a forum outside the declared jurisdiction, since the draft may not apply as written.